**Q: We'd like a fresh Claude organization just for Enterprise Frontier Safeguards. I figured any organization our company owns can use EFS automatically after approval. Can I just make one?**

Ownership alone isn't enough. On Claude Platform, an organization gains the ability to use Enterprise Frontier Safeguards (EFS), which is in beta, only after it's linked to your company in the Verification Portal, Anthropic's site for applying to programs.

You can pick a new organization during setup. In that case, the portal usually creates it at the moment you accept the EFS terms. Leaving with **Finish without terms** or **Cancel** won't create one.

Decide on your list of organizations in advance, because a link is something your company can't remove by itself.